**Leaving read-only status: upgrade or loss of access**

A GitHub repository stops being read-only for a Claude Code agent proxy profile (a reusable access-policy bundle) in two opposite ways: the profile gains write access, or it loses even read access. The Claude Compliance API feed, `GET /v1/compliance/activities`, puts both outcomes in one list, so membership alone does not tell them apart. The list is limited to 100 numeric IDs and stays empty whenever the entry lacks `read_only_repo_count`. It is named `read_only_repo_ids_removed` and sits under `github_access_changes` on `ccr_agent_proxy_profile_updated` activities.